A Claude Code subagent that can message other agents needs to know which names work in the `to` field of `SendMessage`. Claude Code supplies non-fork subagents with a system reminder naming `main` plus the session's other named agents, provided two conditions hold: `SendMessage` is among the subagent's tools, and some other agent has a name, whether as an agent team teammate or one Claude named at spawn time. The list is fixed when the subagent launches and omits agents named later. It is called the sibling roster.